**I merged an imported project into my existing one. I assumed Claude would pick up the imported instructions automatically, but it hasn't, and the project chat is missing. What happened?**

Imported instructions wait for your approval. After a merge in Claude Desktop on third-party (3P), they're shown in the existing project for review. Claude keeps following the project's own instructions and follows the imported ones only once you accept them. In the notice on the project's page, click **Use as is**, or click **Review instructions** to edit and save them. Until then, a project that has a project chat opens without it. One version caveat: before Claude Desktop 20.10192.0, the merge deletes the imported instructions if the existing project has instructions of its own.